**True or false: five claims about axt-verify**

Each statement concerns the verifier for the Access Transparency transparency log, which is in beta on Claude Platform.

**"Anthropic hosts the verifier for you."** False. `axt-verify` is an open-source, single Go binary at github.com/anthropics/axt-verify, and you run it on your own infrastructure. Writing your own is possible by following the verification checklist with a tlog-tiles library that supports ECDSA note keys.

**"An event listed out of order is missed."** False. `axt-verify run` begins reading the Activity Feed 7 days, by `created_at`, before the newest event its previous run read. That exceeds the feed's delivery time of 2 business days, and `--overlap` adjusts it.

**"A clean `run` shows my entire history is unchanged on the feed."** False. Only events in the 7-day window are re-read. Retain your exports. To catch an older event that was removed or rewritten, export that range again and compare, and optionally check the new export with `axt-verify events FILE`.

**"A checkpoint signature failure can sometimes be fixed by upgrading."** True, in one case. The tool prints 8-hex-digit key hashes for the checkpoint's signatures and for the trusted key that failed. If the checkpoint has the ECDSA key that Anthropic's published fingerprints list as signing on the run date (old or new on a planned switch date) and your release trusts another ECDSA key, install the release with the signing key. Anything else, an unlisted hash included, is a security finding.

**"An ML-DSA-65 hash on the checkpoint explains a signature failure."** False unless your release has that key built in. Checkpoints signed from February 5, 2027 carry that hash as well.